**Keeping photo captions flowing on match day**

A local newspaper's editing tool suggests captions from photographers' typed notes by calling Claude Opus 5.6 on the Claude API. One Saturday evening the calls keep failing with HTTP 529, and editors need something on screen within minutes. The developer's stopgap is a blank field and an apology.

A 529 (`overloaded_error`) means high API demand or service capacity being reached. Retrying with exponential backoff, where each wait is longer than the last, comes first. When that is too slow for the deadline, using a different model is a recognized workaround, and Haiku is often less loaded.

The tool can catch the 529, change the request's `model` parameter to a valid Haiku model ID, and send the request again. "Often" is not "always", so the fallback call needs its own error handling.